A rate-limited request to a `claude-opus-5-5-fast` deployment has no `speed` field to remove, so fallback code written for the Claude API won't carry over unchanged. What has to change is the destination: the retry goes to a deployment of the standard Claude Opus 5.5 model. This is how falling back from fast mode works on Claude in Microsoft Foundry, where the deployment, not the request, determines speed.